**Requirements for continuing a Claude conversation in a different Slack channel**

A public channel that includes both the requesting person and Claude as members can receive a conversation from another public channel's thread. The channel has to reach Claude as a channel mention, which is why the person selects it from the list that Slack's `#` autocomplete offers. A private channel is not a valid destination. These rules govern the channel form of `!fork`, the Claude Tag command that continues a thread's conversation in a new thread, written as `@Claude !fork #channel <prompt>`.